**Q: My Claude API agent's context keeps ballooning. I assumed context editing or compaction is always the fix. Is it?**

Not always. Context editing drops content once it is stale, such as old tool results, and compaction summarizes older turns in place. Both are enabled through beta flags (`context-management-2025-06-27`, plus `compact-2026-01-12` for compaction). Both also assume that the work is one continuous thread whose earlier steps you might still need.

When a subtask is self-contained and you only need its result, you can spin it off as a subagent instead. A subagent is a nested messages loop with its own context. A lookup that returns a huge ledger, from which you want only a row count and a median, fits this pattern: the subagent reads the ledger and the main loop receives one line.